# Deprecated `id` field of `BetaClaudeTagDeletedBundleTarget`

The `id` field of `BetaClaudeTagDeletedBundleTarget` is deprecated. This object is the response of Detach Bundle, the beta Claude Tag endpoint in the Claude API that detaches a Bundle from a Slack channel or workspace. `id` is a string holding the identifier the Bundle Target had. Its replacement is `bundle_target_id`, which always has the same value as `id`.